**Transcript grading: the weakest agent signal**

Transcript grading scores a Claude agent on whether it said the right things during a run, and for agents it is the weakest signal available. Its use should be confined to process guardrails, for instance whether the agent asked before deleting or avoided leaking a secret. End-state checks, which inspect what the agent left in its workspace, do the main grading. A model judge is reserved for qualities those checks can't see, such as readability, minimality and the PR description.